A project with `aiplatform.googleapis.com`, the Agent Platform API, turned on has the service required by Claude Models on Google Cloud (Google managed). In the Google Cloud console, that offering appears as Claude models in Model Garden. Someone looking for the Anthropic-operated Claude API should instead find the console option whose label reads **Anthropic managed**, which is Claude Models on Google Cloud (Anthropic managed).